Only one file is meant to be run when a platform's customer creates an Amazon S3 bucket for Enterprise Frontier Safeguards (EFS), and it isn't the review copy of the CloudFormation template or Terraform file in Anthropic's documentation. The right one comes with commands that already carry the customer's user profile ID and the platform's organization ID. Find it in the Claude Console's **Connect storage** dialog box, at the step named Create in AWS.